**`md5` came back null for one of the files Claude generated. Bug? And what format is it normally?**

It isn't a bug. When you fetch metadata for a Claude-generated file from the Claude Compliance API with `GET /v1/compliance/apps/chats/generated-files/{claude_gen_file_id}`, the `md5` field is null whenever no stored hash is available for that file. When a hash does exist, the value is the MD5 of the stored file, written as a lowercase hex string. Your code should accept either a string or null there. The sibling `/content` endpoint, which serves the file's bytes, also sets a `Content-MD5` header, base64-encoded, computed over the bytes it serves.